**Timeouts in LiteLLM or text-waiting clients during reasoning**

A client that expects text to arrive, LiteLLM included, can time out while Claude Sonnet 5.6 is still thinking, so code that migrates to this model has to guard against that. Streaming user interfaces face a related gap on the Messages API. The summary of the model's reasoning isn't sent until the reasoning is over, which leaves it unusable as a live progress display. Use another progress indicator, or adopt thinking titles (in beta) as the replacement for streamed thinking summaries.